The isolved People Cloud connector for Claude, which brings isolved HR data into Claude, authenticates via OAuth. Its Claude marketplace listing states that it only accesses data that the user's role is authorized to see. The listing also states that capabilities vary based on two things: the organization's isolved configuration and the services that the organization has enabled.